About one tenth of the tokens per task was enough, in Anthropic's OSWorld Verified testing, for one model at its low thinking-effort setting to score similarly to Claude Sonnet 4.6 at max effort. The same model beat all Claude 4.6 family models on that benchmark when token usage and effort settings were equivalent. Anthropic reported both results in its computer and browser use best practices article on May 13, 2026, and the model was Claude Opus 4.7.